Two deployments of one hotel front-desk assistant share the same Python code, yet only the one on the Claude API picks up a refused, half-finished reply where it left off. The other, on a cloud platform, always starts over. The responsible line is `if details.fallback_has_prefill_claim:`.

That flag is part of fallback credit, the beta (header `fallback-credit-2026-07-01`) that bills a post-refusal retry on another model at cache read prices when the retry sends the refusal's token. Some cloud platforms can leave the flag out, and a truthiness test treats a missing value as a no. Only an explicit `false` should skip the continuation attempt:

```python
details = response.stop_details
if details and details.type == "refusal":
    token = details.fallback_credit_token
    try_continuation = bool(token) and details.fallback_has_prefill_claim is not False
```

If the API rejects the continuation with a 400 error, the code steps down to resending the original messages with the token.